**`multiagent.multiagent_20261001`**

`multiagent_20261001` is a block under `multiagent` on the `anthropic_beta_agent` resource of the Anthropic Terraform provider, and it has three optional settings. `advisor` decides whether the session's primary thread can consult an advisor model and defaults to disabled. `subagents` decides whether the agent can spawn session threads and defaults to enabled. `workflows` decides whether the agent can start workflow runs and also defaults to enabled. Removing any of the three from the configuration keeps its current value.

```terraform
multiagent = { multiagent_20261001 = { workflows = { enabled = {} } } }
```